# Design note: a resume loop for a Claude agent that thinks and calls tools

Our agent calls the Claude API on `/v1/messages` with thinking, forced tool use through `tool_choice`, and context editing. We are enabling Resumable Messages, which is in beta under the `resumption-2026-10-08` header. A paused response gives us a resumption token, and the next request continues the turn by sending it:

```json
"resumption": { "type": "enabled", "token": "Er0BCkYIBxgC..." }
```

## Sizing before we resume

We want a token count ahead of each resuming request. The token counting endpoint takes `resumption`, and its result covers the incomplete block, meaning the block that the pause cut off. We can send the same resumption token in the real request afterward, because counting leaves it usable.

## Signature checks

Our validator flags any `thinking` block without a signature. It must skip incomplete ones. A half-finished `thinking` block is unsigned, and its signature comes when the block is finished.

## Expectations about tool calls

An existing assertion says that every response under a forcing `tool_choice` holds a tool call. That assertion goes away. The setting governs the turn as a unit, so after a pause the same model isn't compelled to call a tool again.

## Context edit logging

Logs should not report repeated edits as new ones. When a request includes a token of type `available`, the edits from earlier are applied again. A server tool result has to occur before that request makes any new edit.